When a Claude Enterprise parent organization disables the Compliance API, one group of organizations beneath it keeps the API running, and those same organizations can't disable it themselves either. The reason is a dependency: without Anthropic's Compliance API, Safety Cases and Access Transparency would lack something they need. The organizations in this position are linked Claude Console organizations that have Enterprise Frontier Safeguards. The ban on self-service disabling applies to any Claude Console organization with Enterprise Frontier Safeguards.